No matter which teammate signs in, Dmitri's inventory server answers `401`. Freshly issued tokens fail the same way, so he has ruled out a single bad account.

When every token sent to an OAuth-protected MCP server gets a `401`, the way forward is to decode a test token and compare it with the server's settings:

- `iss`, the issuer claim, must be exactly the same as the configured `ISSUER`.
- `aud`, the audience claim, must contain exactly the expected audience. In the example servers of the MCP authorization guide, that is `http://localhost:3000/mcp`.
- The clocks of the MCP server and the authorization server must agree.

If the token isn't a JWT, it needs opaque-token handling instead: the authorization server's SDK or validation API if it has one, or token introspection if it supports that.